**Workload identity behind an outbound firewall**

An operator tightening outbound traffic might block the cloud metadata server along with everything else. That rule needs an exception when the service authenticates with workload identity or another kind of instance-metadata credential. For Claude apps gateway, the gateway that Claude Code developers sign in to, custom egress controls should permit access to the metadata server in every deployment that relies on such credentials.